**Seeing which users cost the most from the command line**

To list spend per user since September 1, 2026, an organization needs a Claude Enterprise plan and an API key carrying the `read:analytics` scope. With that key stored in `ANTHROPIC_API_KEY` and passed as a bearer token, one curl command fetches the first page:

```bash
curl -G https://api.anthropic.com/v1/organizations/analytics/user_cost_report \
    -H 'anthropic-version: 2026-10-21' \
    -H "Authorization: Bearer $ANTHROPIC_API_KEY" \
    -d 'starting_at=2026-09-01T00:00:00Z'
```

The endpoint called here is Get Per-User Cost. It is legacy, and `GET /v1/organizations/analytics/cost` in the Usage and Cost Analytics API is the choice for new work.